Reviewing a long draft, a general counsel finds that every legal reference carries the same warning label, and she cannot tell which ones deserve her limited time.

Anthropic's aia-generation skill, part of the ai-governance-legal plugin in claude-for-legal, is written to avoid that result. It tells Claude to tag every citation in an AI impact assessment (AIA) with its source, covering regulatory text, delegated acts, guidance and standards. Citations drawn from model knowledge receive one of three tiers in place of a single blanket "verify" tag:

- `[settled]` for stable, well-known references
- `[verify]` for real citations that should be checked
- `[verify-pinpoint]` for pinpoint citations, which carry the highest fabrication risk

The skill's stated reason is that tiering shows where the real verification work lies.